A developer who needs to set up Zoom app credentials, pick an OAuth grant, request scopes, handle token refresh, or debug an auth failure has a dedicated Claude workflow for those tasks. All five belong to the goal of getting Zoom authentication implemented correctly. The workflow is invoked as `/setup-zoom-oauth`, and it ships as a skill inside the Zoom plugin, a partner-built plugin in the GitHub repository anthropics/knowledge-work-plugins.